While reviewing a pull request, a tech lead at a gym-booking company notices that the server reads and rewrites the same client library file separately for each of its three in-chat widgets. She asks how often that work really needs to happen. The widget-templates reference of the `build-mcp-app` skill, in the `mcp-server-dev` plugin of anthropics/claude-plugins-official, advises doing it once per server startup, or at build time, and reusing the resulting `bundle` string across all widget templates. Here `bundle` is the `@modelcontextprotocol/ext-apps/app-with-deps` code rewritten to expose `globalThis.ExtApps`. Every template has the same placeholder, so one string serves all of them, and each widget needs only its own substitution:

```typescript
const pickerHtml = readFileSync("./widgets/picker.html", "utf8")
  .replace("/*__EXT_APPS_BUNDLE__*/", () => bundle);
```

Her review comment asks for a single `bundle` constant shared by every widget.